An engineer at a logistics company has written two ways of finding passages for her Claude-powered assistant, and each has its own copy-pasted scoring script. The scripts have drifted apart, so their numbers are no longer comparable.

The Claude Cookbook guide "Retrieval augmented generation" avoids this by passing the retrieval method in as an argument. Its Python function `evaluate_retrieval(retrieval_function, evaluation_data, db)` calls whichever function it receives once per evaluation item:

```python
retrieved_chunks, _ = retrieval_function(item["question"], db)
```

To be scored, each of her methods must accept the question text and the database `db`, and return two values. The first value is the retrieved chunks (pieces of documents), and the second is discarded. The guide scores its baseline with `evaluate_retrieval(retrieve_base, eval_data, db)`. She can swap in either of her functions for `retrieve_base`, and both go through identical precision, recall, F1 and Mean Reciprocal Rank code.